# Sorting a product's features by who can pay

A support-desk product has five features built on the Claude API, and its team wants to move costs to customers with Linked billing. This beta feature of Claude Platform OAuth bills a request to a customer's linked Claude organization. The request names the customer's user profile (the record that stands for them) in the `anthropic-user-profile-id` header, carries the `user-profiles-billing-2026-10-01` beta header, and includes this in its body:

```json
"billing_policy": { "bill_to": "user_profile" }
```

The team checks each feature against the endpoint it calls.

| Feature | Built on | Customer can pay |
| --- | --- | --- |
| Reply drafts | Messages API (`/v1/messages`) | Yes |
| Chat widget | OpenAI SDK compatibility (`/v1/chat/completions`) | Yes |
| Spreadsheet analysis | Messages API with billable code execution | No |
| Nightly ticket tagging | Message Batches | No |
| Refund agent | Claude Managed Agents | No |

An ordinary organization keeps the last three by paying for them itself. To ask for another endpoint, the team contacts Anthropic support.

The outcome differs for an organization that Anthropic has *limited to billing customers*, which must bill every model request to a linked user profile. It can't use anything that is unable to bill a customer, so the last three features would be out of reach. It could also bill only profiles whose `access_type` is `passthrough`, because billing an `application` profile returns `linked_billing_required`.

Moving the cost doesn't move the traffic. Reply drafts and chat requests still run in the product's organization, so its rate limits, usage tier, model access, and service tier apply. The models available for a customer-billed request are the ones that the product's organization can access.